A Claude certification, Anthropic says, represents validated capability rather than course attendance. Every exam is proctored (taken under supervision) and identity-verified. Each was designed by subject matter experts, including Anthropic's own Applied AI team, to reflect real work done in the field. Each credential also maps to a specific role, a design meant to let a buyer know what a certified person was tested on.